If one of your custom spinner tips never appears in Claude Code while the rest of the settings file works, two behaviors could explain it. An invalid entry is dropped with only a debug warning, and the file itself is not rejected. There is also a cap: Claude Code reads no more than 200 tips, counting inline entries in `tips` together with those loaded through `tipsFile`, a field that requires v2.1.247 or later. Both fields are part of the `spinnerTipsOverride` setting.